# Run, session, or server: what each concurrency limit measures in self-hosted Claude Managed Agents

A limit on a self-hosted Claude Managed Agents server is easier to read once you know its scope, meaning the thing that it counts against.

**Per workflow run.** A dynamic workflow run starts agents, and two settings bound it. `workflows.max_agents_per_run` is a total, `1000` by default, and a run that asks for more ends in an error. It goes from `1` up to `10000` with `store.backend: postgres`, or up to `2000` with `memory`. `workflows.max_live_threads_per_run` counts agents at one moment, `64` by default, and the others wait.

**Per session.** `workflows.max_live_threads` (default `128`) covers the agents that all of a session's runs have at once. It shares the range of `workflows.max_live_threads_per_run`: a minimum of `1`, and a maximum of `2000` with `postgres` or `128` with `memory`. Subagent threads have their own allowance, `limits.max_live_subagent_threads` (default `25`, from `1` to `4000`), and workflow agents don't count toward it. A subagent thread counts, even when idle, until it's archived or terminated, and an agent at the limit can't start another subagent.

**Per server.** With `postgres` only, `scheduler.max_concurrent_turns` (default `128`, minimum `1`) is the most turns that one server runs at once. The server adds slots reserved for subagent turns, a quarter of the value and never fewer than `4`, which makes 32 by default. Workflow agents get a separate limit equal in size to the setting.

**Per session on each server.** `limits.max_streams_per_session` (default `64`) counts the event streams that clients have open on each server for one session and its threads. Opening another at the limit returns a `429` error, and `0` removes the limit.